**Q: My per-session sandbox dies right away with an error about the environment key, and no tools run. I should just pass the key in, right?**

Don't, even though the message names it. A self-hosted worker for Claude Managed Agents (beta) quits with that error, without running any tool calls, when it has neither a usable work item secret nor an environment key. A worker too old to run on the secret alone fails identically. Check two things. First, the worker's version: at least `ant` CLI 1.32.0 (1.33.0 for memory stores), Python SDK 1.5.0, TypeScript SDK 0.125.0 or Go SDK 1.72.0. Second, that the session's secret actually arrives in the sandbox, typically as `ANTHROPIC_WORK_SECRET`. The environment key opens every session in the environment, and the agent's commands could read it.